**Q: Do I have to pick Auto or Manual for every message in Claude Science? Or am I locked in once the chat starts?**

Neither. The permission setting in the Claude Science message box covers the whole conversation, so you don't need to choose again with each message. It also isn't fixed: you can change it at any time. For instance, you might begin on **Manual**, where Claude asks before using new tools or opening new sites, and later move to **Auto**, where Claude works without stopping to ask about each step and automated safety checks run before most actions. Going from Auto to Manual partway through is just as possible.